**Q: Anything prebuilt in Claude Cowork for NDA triage? Our ops lead also wants help with change requests.**

Anthropic publishes a ready-made plugin for each need. A plugin is a bundle of connectors, which link Claude to your tools, and skills, which are repeatable task instructions. NDA triage is in the Legal plugin, along with skills for contract review, signature requests and vendor checks. That plugin's connectors are Box, Egnyte, DocuSign, Slack and Atlassian. Change requests are in the Operations plugin, which also has skills for vendor reviews, process documentation and capacity planning, paired with Jira, Asana and Notion. Note the similar names: vendor checks belong to Legal, and vendor reviews belong to Operations.